Known potential risks, known potential benefits, and an assessment of potential risks and benefits are three separate headings that together form a protocol's Risk/Benefit Assessment. That assessment sits after the Study Rationale and Background in the Introduction, numbered Section 2. Ahead of it, the Synopsis, the Schema and the Schedule of Activities (SoA) make up the Protocol Summary, numbered Section 1. The layout is that of the clinical-trial-protocol skill's template in Anthropic's anthropics/healthcare GitHub repository, `FDA-Clinical-Protocol-Template.md`.